Lucía is a hobbyist who wants to write her own small script that types into a sample chat project without using its web page. She has the backend running and needs to know where to connect and what to say.

The Simple Chat App demo in anthropics/claude-agent-sdk-demos listens for WebSocket connections at `ws://localhost:3001/ws`. A client sends two kinds of message there, told apart by the `type` field:

```
{ type: "subscribe", chatId: string }
{ type: "chat", chatId: string, content: string }
```

The `subscribe` message subscribes the client to a chat. The `chat` message sends a message, with the text in `content`. Both carry a `chatId` string that says which chat is meant, and only `chat` carries `content`. Creating a chat is handled elsewhere, by the REST endpoint `POST /api/chats`, so Lucía's script would use both interfaces.